**How far to trust the assumptions in Claude's theory-of-change diagram**

The assumptions that Claude surfaces in a theory-of-change diagram in chat are a reading of the program, not a verdict. Each one appears as a note under an arrow in the program's causal chain, and users should check these notes against their own understanding. Claude may mark as strong an arrow that the user has been privately worried about. In that case, telling Claude what the user has seen lets the note be rewritten around that evidence.